**Q: I copied Anthropic's long-output note for Claude Fable 5.1 and it has `[max_tokens]` in brackets. Does the API fill that in for me?**

No, you fill it in yourself. The bracketed text is a placeholder for the `max_tokens` value you set on that request. With a limit of 64,000, the note's opening sentences become:

```text
Everything produced in one reply, including any reasoning or drafting done before the reply, counts toward a single limit of about 64,000 tokens. If that limit is reached before the reply is finished, the person receives a cut-off response and has to start over.
```

Those sentences tell Claude Fable 5.1 that reasoning, drafting and the reply all draw on one shared limit, and that running out early leaves the person with a truncated answer. The note goes at the end of the user message on long-deliverable requests at `xhigh` or `max` effort.